**I'm assuming the Engineering plugin for Claude does nothing until I hook it up to our team's tools. Is that right?**

No. The Engineering plugin's listing in the Claude plugin marketplace says it "Works with your existing tools or standalone." Both modes are described as options, so by the listing's account, connecting other tools is not a precondition for using it. The workflows the plugin is described as covering are standups, code review, architecture decisions, incident response, and technical documentation, and the statement about existing tools or standalone use is made for the Engineering plugin as a whole.